# The anthropics/devcontainer-features Repository

Anthropic's GitHub repository anthropics/devcontainer-features is a home for Dev Container Features. These are units that a devcontainer pulls in by listing them in its `devcontainer.json` configuration file, and the repository's README points to containers.dev/implementors/features/ for more on the format. Among the features the repository contains is one whose job is to install the Claude Code CLI.

## How the repository is laid out

Two locations are listed as the repository's contents:

- `src/claude-code` is where the Claude Code CLI feature itself lives.
- `test` is where the automated tests for that feature are kept.

The split puts the feature in one directory and the checks that exercise it in another, so a reader looking for the installer goes to `src/claude-code`, while a reader looking for how it is verified goes to `test`.

## What the feature relies on

Node.js is a requirement of the Claude Code CLI feature. The dependency is handled automatically: when Node.js is not already present, the feature installs it. The installation of Node.js is conditional on its absence.

## License terms

The anthropics/devcontainer-features project is released under the MIT License. The details are in the repository's LICENSE file.